Handling ad accounts for multiple clients in a single chat means seeing all connected accounts, going through each client's performance one after another, and applying approved changes to one account at a time so they stay separate. The Claude marketplace listing for the AdWhispr Ads & Marketing Agent plugin describes an included item that does this, called agency-multi-account.